Once a closed personal Claude account's data is deleted, Anthropic can't resend its export. A former account holder whose emailed download link has expired or fails to open therefore needs to reach Support quickly, and an organization owner may have to make that contact for them. Running the export again, the usual fix for an expired link, isn't possible for a link sent at account closure.